**I relaunched a Claude Code workflow without touching the script, yet agents that had already completed ran a second time. I thought unchanged scripts reuse saved results?**

Check your Claude Code version. Before v2.1.305, relaunching an unedited dynamic workflow script could rerun completed agents when its `pipeline()` items or `parallel()` tasks each ran more than one agent. (`pipeline()` runs work per list item; `parallel()` runs a set of agent tasks simultaneously.) Updating Claude Code stops those reruns for new runs.

Other replay rules still apply after updating. Completed agents can rerun if they started after another agent failed, and they rerun if they follow an agent whose prompt changed because an earlier agent returned something different.